**Two kinds of result from Unstructured Transform: converted content and extracted fields**

Unstructured Transform, a plugin in the Claude marketplace, can either convert a document's content into a new format or pull chosen fields out of it. The two results differ in what comes back and in what defines its shape.

| | Converting content | Extracting fields |
|---|---|---|
| What is returned | Markdown, element-level JSON, HTML or plain text | Structured JSON |
| What shapes the result | A configurable pipeline | A schema |
| A use named in the listing | Feeding specification PDFs into a coding task | Pulling structured fields from forms, invoices or contracts |

**Conversion** returns a file's content in a form that, in the words of the marketplace listing, "an agent can act on immediately." The listing names PDF, Word, PowerPoint, Excel, HTML, email and scanned images as inputs, along with roughly 70 further formats.

**Extraction** produces JSON against a schema, a description of the fields that the result should contain. The user may supply the schema. A user who does not have one can let Unstructured Transform draft it.

The names of the plugin's six tools reflect this split. One of them, `start_transform_job`, carries the word "transform", while `start_extraction_job` and `suggest_extraction_schema_for_file` both carry the word "extraction". The remaining three, `request_file_upload_url`, `check_job_status` and `get_job_results`, mention neither.